# Review notes: three columns of an eval report

The audit checklist in Anthropic's `eval-audit-and-sweep` workshop skill asks that an eval's report show three columns for each arm, meaning each model or configuration compared: pass rate, cost per success and latency. Its reasoning is that users usually want the best quality available for a given cost or latency, which pass rate alone rarely tells them. Claude also checks that each metric reflects the model under test and not the rig around it.

**Latency column.** Two measures matter here. Time-to-first-token (TTFT) ends when the first token arrives and time-to-last-token (TTLT) ends when the last one does, and both begin when the final, successful request is sent. Neither should contain client-side retry loops or backoff sleeps, waiting in a local queue or semaphore, connection setup that a real deployment would amortise away, or post-processing after the stream has closed.

**Pass-rate column, answer format.** Exact-match and substring graders can mark right answers wrong over surface details: casing, whitespace, units, thousands separators, markdown fences, boolean or numeric formatting such as `4` against `4.0`, or a full sentence around the answer. The checklist reports that re-audits of public benchmarks have shifted reported accuracies by tens of points after grading was relaxed. Its remedy is to normalise prediction and expected answer before comparing them, or to accept any of a few equivalent forms.

**Pass-rate column, solution route.** A grader can also reject valid work by insisting on one path, whether an exact sequence of tool calls, a specific phrasing or a particular intermediate step. The checklist prefers grading the outcome, which means confirming that the answer is correct and appropriately grounded while leaving the full trajectory open.

**Cost column.** Cost per success sits beside the other two so that quality-versus-cost and quality-versus-latency tradeoffs are visible rather than implied.